The executive-briefing skill in Anthropic's claude-agent-sdk-demos repository prescribes a one-page template for every executive briefing. A header names the topic, the date and the audience, in this form:

```
EXECUTIVE BRIEFING: [Topic]
Date: [Date] | Prepared for: [Audience]
```

Five headed parts follow in order: Bottom Line, Key Findings, Implications, Recommended Actions, and Risks & Considerations. A footer closes the page with a brief list of sources and a contact for questions.